**`PermissionRequest` hooks in `-p` runs with no permission host**

A `PermissionRequest` hook can approve a tool call in a Claude Code run where nobody can answer a permission prompt. That situation arises in a non-interactive `claude -p` run, outside `dontAsk` mode, that has no permission host, such as a `--permission-prompt-tool` or an Agent SDK `canUseTool` callback. In such a run, a call that would prompt you is denied unless something approves it, and a `PermissionRequest` hook is one thing that can.